A team running Claude Sonnet 5.5 with thinking off changes only the model ID and finds that the call now fails with status 400. The Python request looks like this:

```python
client.messages.create(
    model="claude-sonnet-5-6",
    max_tokens=4096,
    thinking={"type": "between_tools"},
    messages=[{"role": "user", "content": "..."}],
)
```

Claude Sonnet 5.6 answers with an `invalid_request_error` that reads:

```text
"thinking.type.between_tools" is not supported for this model. Use "thinking.type.adaptive" and to minimize thinking, set "output_config.effort" to "low".
```

The cause is the leftover `"between_tools"` setting. It switches thinking off on Claude Sonnet 5.5, but thinking can't be disabled on Claude Sonnet 5.6.